**Grepped our monorepo and found two model IDs ending in `-20250514`, one Sonnet and one Opus. What should each become?**

Both models were retired on June 15, 2026, and from then on all requests to them on the Claude API returned an error. Anthropic recommended these replacements:

| Retired model ID | Model | Recommended upgrade |
|---|---|---|
| `claude-sonnet-4-20250514` | Claude Sonnet 4 | Claude Sonnet 4.6 |
| `claude-opus-4-20250514` | Claude Opus 4 | Claude Opus 4.8 |

The version numbers differ between the two families, so a blanket find-and-replace to a single version would miss the recommendation for one of them. Researchers who needed the original models could request ongoing access through the External Researcher Access Program.